**Hi! I've inherited an old script that calls the Text Completions API through Anthropic's Python SDK. It has worked for ages and I'd rather not touch it. Will it survive an upgrade to 1.0?**

It won't. The legacy Text Completions API is part of the long-deprecated surface that Anthropic removed in Python SDK 1.0, so a script that reaches it through the SDK has nothing left to call after the upgrade. You'll have to change that code before moving to 1.0. Anthropic's migration guide for the release gives before-and-after snippets for every change, this removal among them, and it is the reference to work from when you rewrite the calls.